A backend developer planning a trip-planning prototype wants a Seattle forecast from a colleague's Java weather server, but he is guessing at names like "forecast" and "lat". In the Spring AI Java weather server, a Model Context Protocol (MCP) server on protocol version 2025-11-25, a client calls a tool by the name of its `@Tool` method and keys the arguments by parameter name.

The server declares `public String getWeatherForecastByLocation(double latitude, double longitude)`, so an initialized Java `McpClient` calls it like this:

```java
CallToolResult weather = mcpClient.callTool(
  new CallToolRequest("getWeatherForecastByLocation",
      Map.of("latitude", 47.6062, "longitude", -122.3321)));
```

The same pattern holds for the other tool: the method `getAlerts(String state)` is reached with `new CallToolRequest("getAlerts", Map.of("state", "NY"))`. To check what the server exposes, he can run `mcpClient.listTools()`.